Enforcement actions on user profiles appear in the Claude API's beta webhooks at two points: when one is opened and when one is resolved. The event data names the action with an `enac_...` ID in `enforcement_action_id`, the affected profile in `user_profile_id` and the organization in `organization_id`. A deprecated `id` is present and `workspace_id` is absent. Opening is `user_profile.enforcement_action_opened` (`BetaWebhookUserProfileEnforcementActionOpenedEventData`), and resolution is `user_profile.enforcement_action_resolved` (`BetaWebhookUserProfileEnforcementActionResolvedEventData`).

```text
type: "user_profile.enforcement_action_opened"
enforcement_action_id: string
organization_id: string
user_profile_id: string
id: string
```